**Components: the parts of a plugin**

Components are the building blocks of a Claude Enterprise plugin, the package that extends Claude for an organization's members. Six types exist: skill, command, agent, hook, MCP server and CLI. A plugin holds any combination of them. The Plugins API lists them in a plugin's `components` array, as in this plugin that pairs a skill with an MCP server:

```json
"components": [
  {
    "type": "skill",
    "name": "account-research",
    "description": "Researches a customer account before a call."
  },
  { "type": "mcp_server", "name": "crm", "description": null }
]
```